Six suspicious spots turned up when a developer searched a newsroom research agent for code that alters old messages, and there is time to fix two this sprint. Which two matter most?

The agent calls Claude Opus 5.5 on the Claude API, where preserved thinking discards or rejects `thinking` blocks that follow an edited `system` prompt, tool set or message. Each cause of such breaks gets a profile with four items: its `pattern`, its site in the code, whether the edit is deliberate, and how many turns of reasoning it costs. A report table carries these columns:

```text
Pattern | Site (file:line) | Traffic class | Deliberate? | Conversations affected | First-break turn | Reasoning lost (turns)
```

The causes are ranked by reasoning lost, so the top rows show where the sprint should go. Causes with no append-only form are listed as *measured and decided*, with the setting chosen.